Storing an API key for sandbox code in a Claude Managed Agents vault means supplying the secret's name, its real value, the hosts it may be sent to and, optionally, the request parts that receive it. These map to `secret_name`, `secret_value`, `networking` and `injection_location`:

```json
"auth": {
  "type": "environment_variable",
  "secret_name": "NOTION_API_KEY",
  "secret_value": "ntn_your-secret-here",
  "networking": { "type": "limited", "allowed_hosts": ["api.notion.com"] },
  "injection_location": { "header": true, "body": false }
}
```

A human-readable label such as `"display_name": "Notion API key for sandbox"` goes one level up, outside this block. Everything else, including `type: "environment_variable"`, belongs in `auth`. Self-hosted sandboxes cannot use the type.